An older utility in a running-coach app tags the final block of every request for caching. A new teammate adds the request-wide caching switch on top of it and sees no change in behaviour or cost.

That result is expected on the Claude API. Automatic caching, the top-level `cache_control` field, puts its breakpoint on the last cacheable block. If an explicit `cache_control` marker with the same TTL (cache lifetime) is already on the last block, automatic caching becomes a no-op:

```json
"cache_control": {"type": "ephemeral"},
"messages": [
  {"role": "user", "content": [
    {"type": "text", "text": "Plan my long run.", "cache_control": {"type": "ephemeral"}}
  ]}
]
```

Here both use the 5-minute default, so the request succeeds. The pairing is fragile, though. Adding `"ttl": "1h"` to only one of the two makes the TTLs differ, and the request then returns a 400. Removing the old utility's last-block marker avoids that conflict.